Contributors who want to start a new working group or interest group in the Model Context Protocol (MCP) project make the proposal on the MCP Contributor Discord, the server for people working on the protocol and its projects. One channel is set aside for this purpose, separate from `#general` and from the channels of existing groups. Its name is `#wg-ig-group-creation`.